**Q: My parser for memory version writers on Amazon Bedrock switches on `type`. If a value turns up that I don't recognize, I should just label the writer as unknown, correct?**

Correct. The beta Memory Versions API reference for Amazon Bedrock gives this instruction for `BetaManagedAgentsBedrockMemoryActor`, the union type that records who wrote a memory version: "Treat a `type` you don't know as an unknown writer." Handle the values your code knows, such as `session_actor` for a write made through a memory tool, and give your switch a default branch that marks the writer as unknown. An unfamiliar `type` should land in that branch and not be mapped onto one of the writers you already handle.